# Worked example: greeting "tunnel" from a Claude Console session

A developer has started the MCP tunnels quickstart stack with Docker Compose. MCP tunnels are a research preview on Claude Platform for reaching private MCP servers. Her tunnel's domain is `abcd1234.tunnel.anthropic.com`, and her proxy config contains this route to the sample server's container:

```yaml
routes:
  echo: http://hello-mcp:9000
```

The key `echo` serves as the subdomain, so the sample server on port 9000 is available to Claude at `https://echo.abcd1234.tunnel.anthropic.com/mcp`.

She opens the Sessions page at `platform.claude.com/sessions` and clicks **Create session**. In the **Agent** dropdown she picks **Create new agent**, types a name, and leaves the prefilled model as it is. Under **MCP servers** she clicks **MCP server** and chooses her tunnel. Two fields carry the parts of the URL: **Subdomain** gets `echo`, and **Path** gets `mcp`.

The card shows **Needs vault**. She leaves it alone, since the sample server asks for no authentication, and **Connect** could be ignored for the same reason. Next she selects an environment. At this step a warning can say that the environment blocks MCP servers. None appears for her, so she clicks **Create session**.

Her first message is:

> Use the hello tool to greet tunnel.

The sample server exposes a tool called `hello` that returns `Hello, {name}!`. The session displays a tool call with its result after it, which is the quickstart's sign that the tunnel is verified end to end.